The `x-api-key` header is where the Claude Compliance API looks for an API key, which makes it the first thing to inspect after a bare 404 `Not found`. Confirm that the header is sent and that its value begins with `sk-ant-api01-` (Compliance Access Key) or `sk-ant-admin01-` (Console Admin API key). If both checks pass, and one path returns `Not found` while others succeed, compare that path with the Compliance API reference, because a nonexistent path yields the same error.

```text
x-api-key: sk-ant-api01-...
```